**A telemetry label under 255 characters can still be too long**

Spaces and accented letters each take three or more bytes of the 255 bytes that Claude for Government allows for a custom telemetry label value. A value with many of them can therefore be refused even when it has fewer than 255 characters. Existing values were left alone and face the check the next time an admin changes the setting. This breaking change came in release 2026.09.02.1 and applied to "Telemetry resource attributes" under Config > Compliance and telemetry.